`default` is the value that `workspace_id` takes when it's omitted from an Anthropic Terraform provider block with `platform = "bedrock"` (Claude Managed Agents on Amazon Bedrock). On that platform the argument identifies an Amazon Bedrock project, and it accepts either `default` or an ID beginning with `proj_`, such as `proj_01AbCdEf23GhIj`. The provider takes the value without checking that the project exists. It also creates neither Amazon Bedrock projects nor IAM roles.